Wen, a student working through Anthropic's agent-sdk-workshop, wants her Python agent to answer in fixed fields. She assumes that she must learn a special format for describing those fields and puts the task off.

Ordinary Python is enough. The feature is structured outputs in the Claude Agent SDK, where the model returns JSON validated against a schema, the definition of the answer's fields and types. In the workshop, that schema is written as a standard Python dataclass or a TypedDict. A shortened version of the workshop's dataclass looks like this:

```python
from dataclasses import dataclass, field

@dataclass
class AccountBriefing:
    account_id: str
    health: str
    risk_signals: list[str] = field(default_factory=list)
```

The schema is then passed to `ClaudeAgentOptions`. The exact parameter name may vary by SDK version, so Wen should check the Python SDK reference for `ClaudeAgentOptions` before wiring it in.